**IPv4-only hosts behind NAT64 and self-hosted Claude Code sessions**

An IPv6-only network may reach IPv4-only hosts by way of NAT64. That route isn't usable for the component that forwards self-hosted Claude Code sessions' requests from your network, which can't open connections to such hosts. The component is the self-hosted Agent Proxy, in public beta, so an IPv4-only service reached through NAT64 is out of its reach on this kind of network.